The clinical-trial-protocol skill in Anthropic's healthcare plugin gives Claude several notes on drugs and biologics. The regulatory pathway "determines everything". An IND (Investigational New Drug application) is required for all of them, with no NSR exemption, meaning no counterpart to the nonsignificant-risk status available to devices under an IDE (Investigational Device Exemption). NCE (new chemical entity) status affects exclusivity and data requirements, and ICH guidelines are mandatory for protocol design.